**I'm new to this. How do I get going with VideoDB in Claude, and what about the videos sitting on my laptop?**

First connect your VideoDB account. After that, you can begin in one of two ways: share a public video link with Claude, or ask, "What's in my VideoDB library?" Videos on your laptop take one extra step, because files on your computer have to be uploaded at console.videodb.io first. So a public link can go straight into the conversation, while a local file goes through the VideoDB console before you ask Claude about it.